**Migrating a gateway from a long-lived key to short-lived tokens**

Suppose your self-hosted Claude Managed Agents server runs on Kubernetes and reaches a model gateway with `supplier: env` and one long-lived key. The gateway now takes short-lived tokens, so the `credentials` block must change to `oauth_exchange`.

1. **Build the callback.** The server will obtain each token in two steps. It calls your HTTP callback for an assertion, a signed statement that is usually a JSON Web Token. It then exchanges the assertion at your OAuth token endpoint and sends the resulting access token to the gateway.

2. **Check the endpoint's expiry information.** Look for `expires_in` in its reply or an `exp` claim in the token. With neither present, the server uses the token without storing it and requests a new one on every model call.

3. **Replace the `credentials` block.** This version authenticates to the callback with a client certificate:

```yaml
inference:
  credentials:
    supplier: oauth_exchange
    assertion:
      url: "https://app.example.com/assertion"
      auth: { type: mtls, cert_file: /etc/callback/client.pem, key_file: /etc/callback/client.key }
    exchange:
      token_url: "https://login.example.com/oauth2/token"
      grant_type: "urn:ietf:params:oauth:grant-type:jwt-bearer"
```

4. **Deliver the files through the chart.** Store the certificate files, plus any client secret, in a Secret. Put that Secret's name in `server.extensionFiles.secretName`.

5. **Correct the paths.** On Kubernetes, `cert_file`, `key_file`, and `secret_file` point at paths under `/run/cma-server/extension-files/`, so the `/etc/callback/` paths above change. For files named `client.pem` and `client.key`, the line becomes:

```yaml
auth: { type: mtls, cert_file: /run/cma-server/extension-files/client.pem, key_file: /run/cma-server/extension-files/client.key }
```

6. **Restart your servers** so that they use the new settings.